The 10x Genomics extension must be added by an Organization Owner when a Claude Team or Enterprise organization uses the Desktop Extension Allowlist, which restricts the desktop extensions that users can access. The Owner's steps are:

1. Navigate to Admin settings > Connectors.
2. Click the "Desktop" tab.
3. Confirm that "Allowlist" is toggled on.
4. Click "Browse".
5. Type "10x Genomics" in the search field.
6. Click 10x Genomics.
7. Click "Add to your team".

Team members then download the Claude Desktop App and install the extension on their own.